**Q: What decides how much network access Claude Tag's sessions get in a given Slack channel?**

The `Environment` setting does. It's on the Advanced tab of a scope's page in the Claude Tag admin console (scopes are the organization-wide Slack page, workspaces and channels), and it picks the cloud environment in which that scope's sessions run. That environment in turn sets the sessions' network access level. A scope with no `Environment` of its own can still run sessions on an environment set on its workspace or on the Slack page, so check those levels too if one channel behaves differently from its siblings. Claude Tag, Claude working in Slack channels, needs a Team or Enterprise plan.